Wanjiru is the administrator for Claude Code at a software consultancy. She wants every developer's sessions to behave consistently, so she restricts which hooks (scripts that Claude Code runs at set events) may run, and she also switches on the company's formatting plugin for everyone. She needs that plugin's hooks to fire despite the restriction.

The restriction is the `allowManagedHooksOnly` setting, and the plugin is force-enabled by managed settings, the settings that an administrator controls. Claude Code 2.1.101 (April 10, 2026) improved how the two worked together: hooks from plugins force-enabled by managed settings ran when `allowManagedHooksOnly` was set.

The condition was that managed settings force-enabled the plugin. Wanjiru kept `allowManagedHooksOnly` set, kept the formatting plugin force-enabled in managed settings, and moved the developers to version 2.1.101 or later.